**Q: So from what I gather, that list of things the tax estimate doesn't cover is supposed to be there every single time, even if I didn't ask about deductions. Have I got that right?**

Yes. The tax-season-organizer skill in Anthropic's small-business plugin tells Claude to list the estimate's exclusions in every output. These are the items the quarterly estimate leaves out, such as state and local income taxes, the QBI (qualified business income) deduction, the home office deduction and retirement contributions. The skill's stated reason is that these items can meaningfully reduce the final tax number, so Claude is told to flag them and leave it to the accountant to apply them.